**Company-provided plugin, hooks not running over SSH in Claude Desktop. Do I just install it on the server myself?**

No, take this one to your organization's administrator. Claude Desktop can drop a plugin's hooks when it copies the plugin to the remote machine, and dropped hooks don't run in SSH sessions. When the plugin comes from your organization, ask the administrator to define the hook on the remote machine. Installing the plugin on the remote machine yourself is the route for other plugins, and only when your organization doesn't rely on the plugin's hook to block actions. If it does rely on the hook that way, the administrator is again the person to ask.